Scores have plateaued for a rail operator's timetable-planning agent. It has to juggle crews, platforms and maintenance windows across a very long chain of steps, and the team's evals on Claude Opus 5.6 still miss the target even after they raised the effort.

This is a case for Claude Fable 5.2, the most capable Claude model. It is meant for demanding reasoning and long-horizon agentic work, and for the moment when evals on Claude Opus 5.6 at higher effort still fall short. Both descriptions match. In their Messages API request, the team changes the model ID from `claude-opus-5-6` to `claude-fable-5-2` and reruns the evals. The price rises from $4 / $20 to $8 / $40 per million input / output tokens. Organizations that use zero data retention should check the data retention requirements before choosing Claude Fable 5.2.